Whether investigation work is tied to a single matter or to the whole practice depends on one setting, `Enabled` under `## Matter workspaces` in the practice-level CLAUDE.md. In-house users have `✗` by default, and practice-level context then applies. If the feature is on and no matter is active, the prescribed question is: "Which matter is this for? Run `/employment-legal:matter-workspace switch <slug>` or say `practice-level`." This check is an instruction to Claude in the internal-investigation skill of the employment-legal plugin, part of Anthropic's claude-for-legal repository.